Launch is a week away for a property-management company's tenant-request agent, and the developer has two tasks left: load the logins for the outside tools that the agent uses, and connect the company's dedicated store for secrets. She wonders whether the order matters.

It does on self-hosted Claude Managed Agents, where you run the server and its database. The server holds such logins as vault credentials, for example of the `mcp_oauth` kind. Once a secret manager is configured, the server keeps the secret of each new vault credential in that secret manager instead of in the database. Secrets that it stored before then stay in the database.

She therefore configures the secret manager first and creates the vault credentials afterward. Any credential that she created during earlier testing still has its secret in the database.